An IT manager at a mid-sized logistics firm has a meeting with the directors in an hour. Her company tracks its security findings in a Defense.com portal, and she wants to know what is still open and how far the fixes have come, without clicking through screen after screen.

Defense.com Threat Analysis, a plugin listed in the Claude marketplace, addresses this. It connects Claude to a user's Defense.com portal, so that the user can view and query open threats, security issues and remediation status, meaning the progress of the work to fix each problem. She opens the plugin's marketplace listing, chooses "Add to Claude", and connects Claude to her company's Defense.com portal. Her questions about open threats and their remediation status can then be put to Claude directly.